# Decision record: why Presien selected Claude

Presien builds safety intelligence for construction and mining. Its choice of a model for the /loop platform, as told in Anthropic's case study, rested on the points below. The comparisons are the company's own account, and the case study does not state which Claude model version was tested.

**Role to be filled.** CEO Mark Richards said Presien turned to Claude "not as a chatbot layer sitting on top of our data, but as the reasoning engine at the heart of our intelligence platform."

**Risk to be managed.** Errors matter in this field. In Richards's words, "In a safety-critical industry, a hallucinated insight is potentially dangerous."

**Criteria.** Presien placed the most weight on how well a model reasoned across complex, multi-source data, and on how reliable it was in multi-step agentic workflows that the team could trust and explain to enterprise customers.

**Finding on other models.** Richards reported that they struggled to orchestrate complicated tool calls, or produced output that needed significant human rework.

**Finding on Claude.** He said instruction adherence was precise and the generated content genuinely usable. Working through Presien's MCP server architecture, which exposes the company's tools, Claude knew which tools to call without explicit instruction.

**Delivery to customers.** End users add Presien's starter instructions and pre-built Skills to their own Claude Project, connected to Presien's MCP server, and /loop users also have pre-built agents. Each interaction reflects the customer's fleet, sites and risk thresholds. Richards said Skills make workflows such as a branded safety report or a site escalation draft repeatable, so anyone on the team can trigger them in seconds.